# Engineering Briefing: Eve Legal's Claude Infrastructure

**Subject.** Eve Legal builds an AI-native platform for plaintiff-side law firms. This briefing covers how it reaches Claude and how it uses Claude internally, as reported in Anthropic's customer case study.

**Access routes.** Eve built the infrastructure around its models itself. Its custom harness reaches Claude in three ways: the native Claude Platform, Amazon Bedrock, and Google Cloud. Switching among them is automatic, so that workflows keep running as the company grows.

**Model assignment.** Work is also divided by difficulty. Claude Opus received the hardest scenarios and the long, multi-turn tasks, while Claude Sonnet handled lighter extraction. When the case study was written, the production default for the platform's most complex work was Claude Opus 4.8.

**Developer tooling.** Eve builds Claude Code into every engineering workflow, including Wall-E, its internal developer productivity system. Wall-E follows this sequence:

- A support ticket or production incident hits Slack.
- Wall-E spins up an isolated environment.
- Claude agent loops debug the issue there and open a merge request.

The case study credits this system with cutting triage from three to four hours down to minutes; its headline figure puts the earlier time at three hours.

**Cost monitoring.** The internal use extends beyond engineering. Eve's finance team relies on dashboards built with Claude, which flag a workflow whose cost creeps up week over week. Writing a demand draft is the example that the case study gives of such a workflow.